**My older integration reads `external_id` off Claude API user profiles, while a teammate's new code reads `external_user_details.reference_id`. Which of us is wrong?**

Neither, as long as each matches the beta header the request sends. Under the legacy `user-profiles-2026-03-24` and `user-profiles-2026-08-18` headers, a returned user profile (the record of an end customer your platform serves) has no `external_user_details` object. Those two headers serve your platform's own reference for the entity, `reference_id`, as the top-level `external_id`.

The `user-profiles-2026-08-18` header also serves `onboarded_at`, the time the entity opened its account with your platform, under the name `external_user_onboarded_at`. When a request uses neither legacy header, both values sit inside `external_user_details`, which is where your teammate's code looks.